Whenever a freelance developer signs a contract with a meal-kit company, a form submission triggers a script that sends that person an invitation to the company's Claude Console organization. The script authenticates with an API key. It worked on January 4, 2027, and a contractor who signed the following week never received anything, although nobody had edited the code.

The likely cause is a Claude Platform default that changed in between. On January 7, 2027, sensitive actions were blocked for API keys by default: in a Claude Console organization, a key could no longer perform them. Inviting members was the example given of such an action.

Because invitations were only one example, the script's owner should also review any other automation that uses an API key to act on the organization. The block was described as a default for API keys, so the credential is the first thing to check.